**Claude Tag: fallback for an unanswered page comment**

Claude Tag offers a second route when a comment sent to Claude on a published page gets no answer: the Slack thread. A message posted there reaches Claude whether or not it is still watching the page for comments. Claude can then pick the page back up from the link it posted in the thread. The user repeats the request as a Slack message instead of waiting on the comment.